On his second day at a recruiting agency, Felix plans to take a candidate to lunch and has two questions. Does the company's policy cover the meal, and how does the finance software work for someone who has never used it?

The agency uses Light, a finance platform for spend, bills, cards and accounting, and the Light connector in the Claude marketplace addresses both questions. Once it is connected, a user can ask Claude to answer questions from two places: the user's company policy and Light help articles. The tool list includes `query_policy`, along with `get_help_articles` and `read_help_article`. Felix can ask Claude what company policy says about meals with candidates, then ask what the Light help articles say about the task in front of him. Claude works within his account and permissions.